**`gcloud auth application-default print-access-token` with Stream Events**

`gcloud auth application-default print-access-token` supplies the Google Cloud access token in the Google Cloud (Anthropic managed) example for Stream Events, the beta Managed Agents endpoint that streams a session's events. The command runs inside `$(...)`, so its output becomes the bearer token of the `Authorization` header.

```bash
curl https://claude.googleapis.com/v1/projects/$ANTHROPIC_GOOGLE_CLOUD_PROJECT/locations/global/workspaces/$ANTHROPIC_GOOGLE_CLOUD_WORKSPACE_ID/invoke/v1/sessions/$SESSION_ID/events/stream \
    -H 'anthropic-version: 2026-10-21' \
    -H 'anthropic-beta: managed-agents-2026-04-01' \
    -H "Authorization: Bearer $(gcloud auth application-default print-access-token)"
```